**I maintain a library whose users run Claude on different clouds. Which API has tool runner support everywhere?**

Build on the Messages API. It is the one API with tool runner support on all seven platforms: the Claude API, Claude Platform on AWS, Amazon Bedrock, Amazon Bedrock (bedrock-runtime), Claude Models on Google Cloud (Anthropic managed), Claude Models on Google Cloud (Google managed) and Microsoft Foundry. The tool runner is the SDK helper that runs your tools and handles the agentic loop. Its Messages API support covers all models, and it carries beta status on every one of those platforms, which is worth telling your users. Managed Agents has a narrower reach: tool runner support for it, also beta, appears only on the Claude API and Claude Platform on AWS.